**Q: Text fields are easy, but how do I find out which values a checkbox, a radio button or a multiple choice field will accept? I'm using the research-agent pdf skill.**

The field info JSON tells you. In the pdf skill of the research-agent demo in anthropics/claude-agent-sdk-demos, `extract_form_field_info.py` adds type-specific properties:

- A `checkbox` field has `checked_value` and `unchecked_value`, the values that check and uncheck it.
- A `radio_group` field has a `radio_options` list. Each option has a `value`, which selects it, and a `rect`, the bounding box of that option's radio button.
- A `choice` (multiple choice) field has a `choice_options` list. Each option has a `value`, which selects it, and `text`, the option's display text.

For a choice field, the field is set to `value`, while `text` is what the option displays.